# Questions and answers: status labels for a TypeScript Agent SDK interface

An interface built on the TypeScript Agent SDK often needs short labels for what a tool call did. The output types in `@anthropic-ai/claude-agent-sdk/sdk-tools` supply the values.

**A user never answered an `AskUserQuestion` prompt. How does my app record that?**
Set `unanswered` in an `annotations` entry of `AskUserQuestionOutput`. Choose `dismissed` when the user closed the question, `replied_in_chat` when they sent a chat message instead, and `skipped` when they skipped it. The same entry can hold `preview` and `notes`.

**What does a cancel button for a running monitor need?**
It needs the `taskId` from `MonitorOutput`, the `Monitor` tool's result. Giving that background task ID to `TaskStop` cancels the watch early. The output also includes `timeoutMs`, and `endsWithFinalResponse` is `true` when the monitor stops at the calling subagent's final response.

**How can I flag a notebook that was only partly read?**
On the `"notebook"` variant of the `Read` tool's `FileReadOutput`, check `file.part`. It appears when the notebook is too large to read whole and `cells` contains only some of it, and it provides `firstCell` and `totalCells`.

**Which pull request labels should I prepare?**
In `BashOutput`, the `Bash` tool's result, `gitOperation.pr` has a `number`, an optional `url` and one of ten actions: `created`, `edited`, `merged`, `commented`, `closed`, `reopened`, `ready`, `draft`, `auto-merge-enabled` and `auto-merge-disabled`. Reporting `gh pr reopen` as `reopened` requires Agent SDK v0.3.234 or later.

**What other git activity can `gitOperation` describe?**
The optional object can also hold a `commit` with its `sha` and a `kind` (`committed`, `amended` or `cherry-picked`), a `push` with its `branch`, or a `branch` operation with a `ref` and an `action` of `merged` or `rebased`.